An investor relations associate is about to send capital statements to the fund's investors. He worries that a number on one statement might not match the fund's own valuation, and he would like to catch it before anything goes out.

The Fund Admin plugin for Claude has a skill for this moment, `nav-tieout`, meant to be used before LP statements are distributed. LP stands for limited partner, an investor in the fund, and the NAV pack holds the fund's net asset value figures. The skill ties an LP statement to that NAV pack. It recomputes the LP's capital account from the NAV components and flags any line on the statement that doesn't agree with the recomputed figures. The associate can then look into the flagged lines while the statements are still in his hands.